A request for a bot that "automatically joins a Zoom meeting and records it" has a fixed starting point in the partner-built Zoom plugin for Claude. Such a bot involves retries, orchestration of raw recording and a handoff to cloud recording, and one document in the `meeting-sdk/linux` skill addresses all three. The routing rule for bots therefore directs Claude to begin with `meeting-sdk-bot.md`.